**Doesn't enabling a customer-managed key automatically re-encrypt the organization webhook endpoints we already had?**

It doesn't. In the organization webhooks beta on the Claude API, an endpoint created before your default workspace's key took effect keeps each value under Anthropic's key until a request encrypts that value. Moving one endpoint takes two Admin API requests, each with the `anthropic-beta: webhooks-2026-10-07` header:

```http
POST /v1/organizations/webhooks/{webhook_endpoint_id}
POST /v1/organizations/webhooks/{webhook_endpoint_id}/regenerate_signing_secret
```

The first is an update, which encrypts `name` and `description`. The second replaces the signing secret and encrypts the new one. Prepare your receiver before sending it: the old secret stops working at once, and later deliveries, including retries of earlier events, are signed with the new secret.